The head of a logistics back office has watched her team's AI project level off. A colleague suggests waiting for a smarter model. She wonders whether the limit lies somewhere else, and whether any company running AI in production has taken a position on it.

Rakuten has. In the description of its Code with Claude session on "AI-nization," the name it gives to driving AI across the company, Rakuten lists among its topics "why the ceiling is set by how work is structured rather than by model intelligence." This is Rakuten's own view, offered in a session that covers the wins and challenges it has encountered and that includes real examples from production.

On Rakuten's account, the place for her to look is the way the work itself is arranged, since that structure, and not the intelligence of the model, determines the upper limit.